**I assumed Claude Desktop always asks before Claude opens another session in split view, but one just popped open. What happened?**

An approval card is the normal behavior when Claude, from a local Code tab session, opens another local or SSH session side by side (v8.23656.0 or later). Two exceptions exist. Sessions started from the current one, such as suggested tasks, usually open without a card unless the current session is in the Plan permission mode. For other sessions, Claude usually skips the card when the current session is in Auto or Bypass permissions. Even then a card shows in some cases, such as when your session is in Auto and the other session is in Bypass permissions. Check your permission mode and where the opened session came from.